**Four of us take turns capturing decisions with Claude Cowork, and I'm worried the log will end up in four different styles. What's the fix?**

Share one custom skill across the team. A skill such as `/decision-log`, saved after you tell Claude your rules for the task, carries three things with it: your entry format, your sign-off rules and your log location. Once you share it with your teammates, anyone can turn a thread into a log entry the same way. The running log then stays consistent no matter which of the four of you captures a given decision.